Claude Fable 5.2 and Claude Fable 5.1 are Covered Models, and both require 30-day data retention. An organization set up for zero data retention (ZDR) gets `400 invalid_request_error` when calling either one, the same result that Claude Fable 5 gives. For Claude Fable 5.1 there is a stated exception: ZDR is possible only if Anthropic expressly authorizes it. The model IDs concerned are `claude-fable-5-2`, `claude-fable-5-1` and `claude-fable-5`.